The knowledge base in the Claude Cookbook tutorial "Claude RAG agents with LangChain v1" (March 14, 2024) is built from two components. The first is embeddings, which are vector representations of text; they are generated in Python through LangChain's `VoyageEmbeddings` class using Voyage AI's embedding models, and these need an API key. The second is a vector database, where the embeddings are stored and queried. Pinecone fills that role and requires a free API key.